When Anthropic has verified a developer's identity, that developer's plugins in the Claude marketplace carry the developer tier Verified. One plugin with this tier sits in the Travel and Trips categories and gives live Indian Railways answers in Claude. Its name is RailCore, and the marketplace lists RailCore as its maker.